**`"auto"` as Claude Code's default permission mode**

`"auto"` is the `permissions.defaultMode` value that makes Claude Code run without routine prompts. Before actions such as shell commands and network requests run, a background classifier checks that they align with your request. The value doesn't take effect from project or local settings, so place it in `~/.claude/settings.json`:

```json
{
  "permissions": {
    "defaultMode": "auto"
  }
}
```